**Beginner question! I want to turn on the Files API for self-hosted Claude Managed Agents, but I don't have a storage bucket. Do I need one, or does everything just go in the database?**

You don't need a bucket, but the database alone doesn't hold the files. With the Files API on, the server keeps each file's contents in your file store, and a file store can be either a bucket or a directory. A directory is therefore an option for you.

The database holds the descriptive part: each file's name, size, and owner. Every file ends up split across the two places, with contents in the file store and those details in the database.